A path like `/Applications/Xcode-26.4.app/Contents/Developer` tells you which of several installed Xcode versions is selected: it is the Developer folder inside that install. Knowing it is useful with Claude Code Desktop on macOS, where the iOS Simulator pane (public beta) displays your app in a simulator using the selected Xcode. To print the path, run this check:

```bash
xcode-select -p
```